ToolUniverse setup on Claude's Team and Enterprise plans has two parts. The Organization Owner makes the desktop extension available to the organization, working under Admin settings > Connectors on the "Desktop" tab. Individual users then install the extension themselves from inside the Claude Desktop App. What the Owner does on that tab depends on whether the organization uses the Desktop Extension Allowlist, the setting that restricts which desktop extensions users can access. ToolUniverse gives Claude a library of 600+ vetted scientific tools.